Computer use, a Claude Platform tool that works through screenshots and coordinates alone, is the one to choose when a task requires a whole desktop. Its neighbor, the browser use tool (`browser_toolset_20260801`), is meant for work that stays inside webpages, in a browser that your application runs. Browser use can draw on screenshots and viewport coordinates too, but it also gives Claude the structure of the page: the accessibility tree, elements, forms, and tabs.